The idle limit is one of three triggers that make a self-hosted Claude Managed Agents worker (beta) finish with a session; the others are the session ending and its work item being stopped. It is 60 seconds by default, but the `cma-sandboxes` Helm chart starts workers with 30 minutes, adjustable through `sandbox.idleTimeout`. Hitting the limit does not close the session. When a new event such as a user message is sent, the same worker or another one claims the session and downloads its memory stores again.